The onboarding lead at a call center sends every new hire a reminder to open Claude Desktop and click to connect the company's knowledge base. Many forget, and she asks IT whether the step can go away.

In Claude Desktop 20.10192.0 or later, it can. A managed MCP server set to **Bring your own client** has two switches for users who should get a connection without a click. **Auto-connect** (`oauth.autoConnect`) signs in with the user's Windows account; on macOS and Linux, users still click. **Auto-connect with your identity provider** (`oauth.enterpriseManaged`) uses the identity provider at which the user signs in to Claude Desktop.

Both are off until turned on. The administrator turns on one and fills in the fields it requires, including **Scope** for either switch. Earlier versions ignore both keys, and users sign in with a click.